**Q: New to Agent Skills here. Is `SKILL.md` supposed to contain everything Claude might ever need for the task?**

Treat it as an overview instead. Agent Skills use progressive disclosure, which means Claude reads detailed material only when a task calls for it. In that design `SKILL.md` works like the table of contents in an onboarding guide: it orients Claude and points to where the details live.

A PDF Skill shows the idea. Its `SKILL.md` can give a short overview and a quick-start snippet, then send Claude to `./reference.md` for advanced features and to `./forms.md` for filling out a form. Claude opens those files as needed.